When a data table or diagram has to appear on the teacher's page and the student's page alike, Anthropic's `k12-lesson-plan-creation` skill (GitHub: anthropics/k12-teacher-skills) puts it in a task's optional `stimulus` list. The same task object carries the facilitation script in `teacher` and the student-facing wording in `student`:

```
{teacher: <facilitation script>, student: <the task as students read it>, stimulus?: [data table or diagram blocks both pages show]}
```

Every investigation or explanation task in a science lesson gets one such object in `lesson.json`, numbered from `shared.t1` up to `shared.tN`.